Cox Communications, the largest private broadband provider in the United States, assigns different Claude models to different jobs. Haiku handles retrieval and summarization, Opus takes the heaviest reasoning, and Sonnet covers work in between. Anthropic's June 29, 2026 case study gives the reason for matching the model to the task as keeping costs down.